**Tools for surveying systems and their risks**

Environments and teams can be listed with `list_environments` and `list_teams`, while services, chaos actions and targets such as hosts or containers are covered by `get_service`, `get_action`, `get_target` and `get_target_stats`. Reliability insight comes from two further tools, `get_service_risk_report` and `get_reliability_advice`. Claude gains these eight tools through the Steadybit connector in the Claude marketplace.